**Q: I'm new to the Code tab in Claude Desktop. I assumed the Browser pane only shows my dev server. Can I keep API docs or my issue tracker open there too?**

Yes. The Browser pane is a full tabbed browser, so documentation, issue trackers, or any other site can sit beside your running app. Press **Cmd+Shift+B** on macOS or **Ctrl+Shift+B** on Windows to open it, or select **Browser**.

Sites that need a login work as well: you can sign in inside the pane, and popup sign-in flows such as Google OAuth are supported. The exception is an organization that sets the `disableBrowserExternalNavigation` managed setting to `true`, which blocks external sites in the pane.